`/video_management/channels` is the path in the Zoom Video Management API for listing and creating channels. A GET request to it lists channels and has the operation ID `listVideoChannels`. A POST request to the same path creates a channel, with the operation ID `createChannel`. Both fall under the Channels tag in the Video Management reference of the Zoom plugin for Claude.

```
GET  /video_management/channels   listVideoChannels
POST /video_management/channels   createChannel
```